alteryx-insights, a skill in the Alteryx plugin for Claude, answers business data questions. It does so with the Alteryx One Insights toolset, which is powered by Alteryx Auto Insights. The plugin's listing in the claude.com marketplace recommends it for analyses such as totals, trends, changes between periods, goal variance and correlations.